**Giving an AI permission to be unsure**

A person who would prefer an admission of uncertainty to a confident guess can say so at the start, before Claude or another AI assistant answers. Stating in advance that not knowing is acceptable is among Anthropic's tips for getting fewer hallucinations, meaning made-up answers. The wording Anthropic suggests for this upfront statement is short: "It's ok if you don't know."